Priya maintains internal tooling for a research desk, and an analyst asked her where the shortcut for drafting the pre-meeting write-up lives and whether it expects any input. She found it in Anthropic's GitHub repository anthropics/financial-services. That repository bundles skills, slash commands and data connectors into "vertical plugins", one per financial-services vertical, and the one she needed is the equity-research plugin.

The slash command is `morning-note`, defined in `plugins/vertical-plugins/equity-research/commands/morning-note.md`. The file opens with this front matter:

```
---
description: Draft a morning meeting note
argument-hint: ""
---
```

That header settled both questions. The description, "Draft a morning meeting note", matched what the analyst had in mind. The `argument-hint` field is an empty string, so the file suggests no argument to supply with the command. Priya sent the analyst the path and the two header lines.